**Troubleshooting: a custom Agent Skill is missing, or visible to more people than expected**

Custom Skills are the Agent Skills you author yourself. Most availability surprises come from two rules: each surface keeps its own Skills, and each surface has its own sharing scope.

**Symptom: a Skill works on claude.ai, but your API integration cannot use it.**
Uploads to claude.ai stay on claude.ai. Upload the Skill again to the Claude API through the Skills API (`/v1/skills` endpoints).

**Symptom: a Skill uploaded through the API does not appear on claude.ai.**
The separation holds in this direction too. Upload it to claude.ai as its own step.

**Symptom: Claude Code does not pick up a Skill that you uploaded elsewhere.**
Claude Code Skills are filesystem-based and independent of both claude.ai and the API. Put the Skill directory in `.claude/skills/` for a project or `~/.claude/skills/` for yourself.

**Symptom: a teammate does not have your Claude Code Skill.**
Check whether it sits in `~/.claude/skills/`, which is personal. Move it to the project location, or share it through a Claude Code plugin.

**Symptom: a colleague can access a Skill you uploaded to the Claude API.**
This is the intended behavior. API Skills are shared across the workspace, and every member can reach them.

**Symptom: on Claude Models on Google Cloud (Anthropic managed), someone working in another workspace can read, use, or manage your Skill.**
A Skill there belongs to a single workspace, but IAM roles, which grant permissions in Google Cloud, apply to all workspaces in the project. Moving the Skill to another workspace in that project changes nothing about access. Use a separate Google Cloud project.